Update Federation Rule, the Claude API's beta endpoint at `POST /v1/organizations/federation_rules/{federation_rule_id}`, does not work on archived rules. A federation rule is an authorization rule that binds an external OIDC identity to Anthropic, and once it has been archived, an attempt to update it returns HTTP 400. The way forward is to create a new rule.